**`enforceAvailableModels`**

`enforceAvailableModels: true`, set in the `cli` block of a Claude apps gateway managed policy, constrains the Default picker option to each policy's `availableModels` instead of the built-in default. As a result, no role gets a 400 on Default. When the key is set in the catch-all `match: {}` policy, a group policy inherits it, as `contractors` does here:

```yaml
managed:
  policies:
    - match: { groups: [contractors] }
      cli:
        availableModels: [claude-haiku-4-5]
    - match: {}
      cli:
        availableModels: [claude-opus-4-8, claude-sonnet-4-6, claude-haiku-4-5]
        enforceAvailableModels: true
```